Before adding a new tool for his team, an operations lead at a podcast network wants to know who stands behind it. His colleague has suggested a plugin for running Spotify advertising, and he asks whether anyone has checked who made it.

The marketplace page answers that question. In the Claude plugin marketplace, the Spotify Ads API plugin has a field called "Developer tier", and its value is "Verified". The marketplace explains the label this way: "Verified plugins come from developers whose identity Anthropic has verified."

The label is a statement about the developer's identity. The operations lead can therefore report that Anthropic has verified who developed the Spotify Ads API plugin, the plugin that manages Spotify ad campaigns through natural language and OAuth.